**Check files** and **Enforce verdicts**, when both are on, put a covered claude.ai upload through the full Inference hooks file check (Claude Enterprise beta), provided it is outside shadow mode and inside the rollout percentage. Anthropic tests the file against the size limit, reads its sensitivity labels, and sends a request called a file frame to the AI security server. The upload waits while the server returns a verdict within the **File verdict timeout (ms)**. `allow` lets the file proceed as usual. `deny` refuses that upload: Anthropic doesn't store the file or pass that upload to Claude.